A screenwriting assistant keeps every block of each Claude reply in its saved conversation. Before resending a declined request to another model, the developer has to decide whether the earlier reasoning goes along or gets trimmed.

The blocks in question are `thinking` and `redacted_thinking`, and the rule on Claude Platform depends on the kind of retry. With server-side or client-side fallback, they are handled for her and she does nothing. If she writes her own retry and sends a fallback credit token, she must send the blocks unchanged, since removing them fails the token's match with the refused request.

Her own retry with no token leaves the choice open: the blocks can stay or go. They should stay when the fallback model can read them. Some models read Claude Haiku 5.5's blocks, for example, so trimming those could discard usable reasoning.